`message.Accumulate` builds a complete Claude message from streamed events in the Anthropic Go SDK. Start with an empty `anthropic.Message{}`, call `Accumulate` with `stream.Current()` on every pass of the `stream.Next()` loop, and check the error that each call returns. Once the loop is done and `stream.Err()` has been checked, `message.Content` holds the complete response.

```go
stream := client.Messages.NewStreaming(ctx, params)
defer stream.Close()
message := anthropic.Message{}
for stream.Next() {
    if err := message.Accumulate(stream.Current()); err != nil { log.Fatal(err) }
}
if err := stream.Err(); err != nil { log.Fatal(err) }
// message.Content now has the complete response
```